**Do I have to tell Claude Code which files to edit when I want a new feature? And what about bugs where I have no idea where the problem is?**

A plain-language description of what you want is the starting point for a feature. From there, Claude Code, Anthropic's AI coding assistant, plans an approach, writes the code across multiple files, and verifies that the result works.

Bugs don't require you to know the location either. Paste the error message you're seeing, or describe the symptom in your own words. Claude Code follows the issue through your codebase, works out the root cause, and implements a fix.